**Choosing where an agent's inference runs**

Pinning the location of model inference for a Claude Managed Agents agent can be done at two levels. At creation time the choice goes into the agent's `model` object, and when one session needs a different location, that session alone can be given an override. The field for this data residency choice is `inference_geo`.